# Glossary: defined terms in the Anthropic SDK for Rust's Individual CLA v2.2

Section 1 of the Individual Contributor License Agreement (CLA) v2.2 for the Anthropic SDK for Rust fixes the meaning of the terms below. "The Company" throughout is Anthropic, PBC.

**You (or Your).** This is the party making the agreement with the Company: either the copyright owner or a legal entity that the copyright owner has authorized. Where a legal entity contributes, it is treated as one Contributor together with every entity that controls it, is controlled by it, or is under common control with it.

**Control.** The term serves the definition of "You" and has three alternative meanings. One is the direct or indirect power to cause the direction or management of an entity, whether by contract or otherwise. Another is ownership of fifty percent (50%) or more of the outstanding shares. The third is beneficial ownership of the entity.

**Contribution.** Any original work of authorship qualifies, including modifications or additions to an existing work, provided that You intentionally submit it to the Company for inclusion in, or documentation of, the Work.

**Work.** The word refers to any of the products owned or managed by the Company.

**Submitted.** The term covers any form of electronic, verbal or written communication sent to the Company or its representatives. Named examples, which are not exhaustive, are electronic mailing lists, source code control systems and issue tracking systems that are managed by, or on behalf of, the Company for discussing and improving the Work. A communication falls outside the term when You conspicuously mark it, or otherwise designate it in writing, as "Not a Contribution."